**Creating, reading, changing and deleting a Zoom event**

To create an event, send POST to `/zoom_events/events` (`createEvent`); a GET on that path lists events (`getEvents`). Work on one event goes to `/zoom_events/events/{eventId}`, where GET reads it (`getEventInfo`), PATCH updates it (`updateEvent`) and DELETE removes it (`deleteEvent`). Event actions have their own subpath, under the operation ID `EventActions`:

```
POST /zoom_events/events/{eventId}/event_actions
```

These calls make up the Events tag of the Zoom Events API, as inventoried by the Zoom plugin in Anthropic's `knowledge-work-plugins` repository.